**The `domain` attribute of a tunnel**

`domain` is a read-only String on each entry of `items` in the `anthropic_beta_tunnels` data source, part of the Anthropic Terraform provider (`anthropics/anthropic`, public beta). It holds the hostname that Anthropic assigned to the tunnel. The value determines routing: an MCP (Model Context Protocol) server URL is routed through the tunnel when the URL's host is a subdomain of this hostname.

```hcl
data "anthropic_beta_tunnels" "all" {}

output "tunnel_domains" {
  value = [for t in data.anthropic_beta_tunnels.all.items : t.domain]
}
```